**I've drafted minutes for years. My understanding is that this skill formats resolutions but won't tell me whether they hold up legally. Correct?**

Correct. The board-minutes skill in Anthropic's corporate-legal plugin (GitHub repository anthropics/claude-for-legal) lists this among the things it does not do: it does not determine whether a resolution is legally valid or sufficient. What it does is draft in house format, meaning the structure and resolution language learned from your company's seed minutes, the earlier minutes used as a template. In the skill's words, "legal judgment on adequacy is the attorney's call." A resolution that appears in the draft in the right house wording has therefore not been assessed for legal adequacy.